Signed contracts arrive all week, so a revenue team may want Claude Cowork to pick up new ones without being asked each time. One arrangement has the team's customized contract-to-ledger skill run at 5pm every weekday, process only executed contracts added to the folder since the previous run, append their ASC 606 fields to the intake sheet and post exceptions to #revenue-ops. This is a scheduled task, created by asking Claude for one or through Scheduled in the sidebar.